**Q: Our MES was written in-house years ago and nobody outside the plant has heard of it. How would Claude for Manufacturing approach that compared with something like Tulip?**

The plugin's known-systems reference, part of the `custom-connector` skill, expects this. Alongside Tulip, Plex MES, Aegis and Critical Manufacturing, it says plants run a great deal of homegrown MES software. Cloud MES products have APIs, while homegrown usually means a database or an export. Its registry, which rates systems by tier on the skill's access ladder, puts Tulip at Tier 3 because an API is available. Homegrown MES lands at Tier 4 or 7, and the registry says the customer's own developer is the only reliable source of truth about such a system.